**Q: We have our own authorization service in front of self-hosted Claude Managed Agents. My scheduled deployment never kicks off a session, and the run history has no errors. What am I missing?**

Your authorization setup explains it. Schedules don't run on a self-hosted Claude Managed Agents server that uses your own authorization service, and this is one of two causes to check when a scheduled deployment starts no sessions and its runs show no error.

The other cause is server availability. If your servers were busy or down, runs can be late or skipped. On a server that doesn't use your own authorization service, check whether missing sessions line up with an outage or a period of heavy load.